**Questions and answers: budgets, async tools and workflow runs in Claude Managed Agents**

These answers concern Claude Managed Agents (beta, header `managed-agents-2026-04-01`) sessions created with a budget, a hard cap on list cost. List cost is what the session has consumed, priced at public list rates.

*When is the cap checked if my session has async tools?*
At two points. The platform checks before each model request, as for every budgeted session, and it also checks before each tool call. After the session reaches the cap, new calls don't run.

*Does list cost freeze at that moment?*
Not necessarily. Open work can go on adding to it until that work ends. A call that you allow at the cap counts as open work.

*My session went idle with `requires_action`. Does that mean it still has budget left?*
It doesn't prove that. With async tools, `requires_action` can precede `budget_reached`. After you supply the confirmation or tool result, the session may show `running` again without making any model request, and then go idle with `budget_reached`.

*Which events mark the pause itself?*
Three kinds, in a fixed order. First, each pausing thread emits `session.thread_status_idle` with a `stop_reason` of `budget_reached`. Second, `session.usage` reports cumulative usage and list cost. Third, directly after the usage event, `session.status_idle` arrives with `budget_reached`.

*What do open workflow runs report?*
Every open run that isn't idle already gets a `workflow_run.status_idle` event.